A museum's audio-guide agent keeps a note on each exhibit. One sculpture is moving from the east wing to the atrium, so its note needs both a new location in the folder scheme and revised directions. Out of REST habit, the developer starts writing a `PATCH` request.

In Claude Managed Agents memory stores (beta), each note is a memory, and the operation that edits one is UpdateMemory. It uses `POST`, not `PATCH` or `PUT`, and it addresses the memory by its `mem_...` ID. The request may change `path` (a rename), `content`, or both together, so a single call covers the move:

```
POST /v1/memory_stores/{memory_store_id}/memories/{memory_id}
anthropic-beta: agent-memory-2026-07-22

{"path": "/atrium/bronze-horse.md", "content": "Now in the atrium, left of the stairs."}
```

Sending only `path` renames the memory, and sending only `content` edits its text.